**We ship prompt template tweaks weekly. I figured those only matter for new chats. Wrong?**

They also reach ongoing chats if your code renders the template again when a conversation continues. On Claude API models with preserved thinking, such as Claude Fable 5.2, a `thinking` block's `signature` records the `system` prompt and all messages preceding it. Should an existing conversation return with a re-rendered system prompt or opening message, that is an edit, and the reasoning after it is either dropped (`drop_block`) or the request fails (`error`). A new template version is one of four events to check. The other three are a process restart, a resume and a deploy. For each, find out whether a conversation in progress gets its original text back or a fresh rendering.